**I work with databases. Why can't Anthropic simply query its training data for a person's name when a privacy request comes in?**

Anthropic says its ability to identify training-data information about a specific individual, in response to a privacy rights request, has limitations, and it gives the reasons. First, personal data that it collects incidentally is not linked to a specific person. Second, models such as Claude do not store text like a database. Third, after training, the models neither have access to the original training data nor pull from it. A person concerned about their data appearing in a Claude response can still contact Anthropic. This explanation is part of Anthropic's privacy guidance for consumer products such as Claude Free, Pro and Max.